**`bash`, custom tools and MCP servers versus read-only memory stores**

The `bash` tool is not stopped from modifying the local files of a read-only memory store in a Claude Managed Agents self-hosted sandbox (beta). The same holds for a custom tool or an MCP server that you serve from the sandbox. Their changes land on the sandbox's disk without being blocked. They go no further, though: for a store attached with `access: "read_only"`, such changes never reach the store itself, because the worker that syncs memory uploads nothing from that directory.